**Q: I assumed I'd paste my base64 image string into the prompt text for Claude. Is that how it works?**

No, the image gets its own content block inside the user message. A content block is one item in the message's `content` list. With the Anthropic Python SDK, an image block has `"type": "image"` and a `source` object that holds the encoding type, the media type and the data:

```python
{
    "type": "image",
    "source": {
        "type": "base64",
        "media_type": "image/jpeg",
        "data": base64_string,
    },
}
```

Here `base64_string` is your encoded file. Set `media_type` according to the file format: the Claude Cookbook notebook "Best practices for using vision with Claude" (May 8, 2024) uses `image/jpeg` for .jpg files and `image/png` for .png files.